Over several months, a fleet-maintenance chatbot in C# has grown a hand-written class that glues text fragments together, stitches up the arguments for tool calls, notes why the reply ended and tallies usage figures. Bugs keep surfacing in it.

The class can be deleted, because the Claude API C# SDK does this work. From a stream it builds the final `Message`, complete with content, tool inputs, stop reason and usage, so code should not assemble these from deltas (the incremental events of a stream). When only the result matters, one call is enough:

```csharp
Message message = await client.Messages.CreateStreaming(parameters).Aggregate();
```

A chatbot that shows text as it arrives uses `.CollectAsync(aggregator)` with a `MessageContentAggregator` and reads `aggregator.Message()` after the loop. The team picks one method per stream, as every pass over a stream sends a new request.